# Design note: governing Claude plugins across an organization

An organization whose members use claude.ai chat, Cowork, and Claude Code has two sets of plugin controls to configure, because installs are attached to different things.

**What an install is attached to.** Chat and Cowork plugins come from the plugins page (claude.ai/customize/plugins) in claude.ai or the desktop app. Each install is tied to the member's account for the organization they're in. Claude Code plugins come from `/plugin` or `claude plugin install` and are tied to a machine, at user, project, or local scope.

**Controls for chat and Cowork.** An Owner assigns every plugin one of four states: **Not available**, **Available to install**, **Installed by default**, or **Required**. On Team and Enterprise plans, an Owner can also remove the plugin directory as a source for the organization. Otherwise the plugins page offers the directory in chat on Free, Pro, Max, Ultra, Team, and Enterprise plans, and in Cowork on paid plans.

**Controls for Claude Code.** An admin works in managed settings, which can allowlist or block marketplaces and force-install plugins. Members on Claude Code v2.1.287 and later browse the directory with `/plugin directory`.

**Where marketplaces can be hosted.** A marketplace is a source that plugins are installed from. One that a member adds personally for chat and Cowork can be in a GitHub or GitHub Enterprise repository, or in a GitLab or Bitbucket repository that is public. Claude Code takes a wider range: any Git repository, GitHub shorthand, a URL, or a local path. Repositories that the organization itself syncs to distribute plugins follow different rules from these.